**Q: I've been asked to stand up the Claude apps gateway for our team. How many config files am I going to be juggling? One for auth, one for routing, one for logging?**

Just one. A Claude apps gateway deployment is configured by a single YAML file, which by convention is called `gateway.yaml`. That file describes everything the gateway does: where it listens for connections, how developers sign in, where inference requests are sent, and which policies and telemetry apply. Authentication, routing and observability are each a section inside that file rather than separate files. You pass its location when you launch the gateway with `claude gateway --config /path/to/gateway.yaml`.